The spreadsheet of projects at a university robotics lab was filled in by many students over the years. Some rows read `git@github.com:lab/arm.git`, some `https://github.com/lab/rover.git`, and some `https://github.com/lab/drone`. A script feeds each row to an agent, and only rows of the third kind get through.

Claude Managed Agents (beta) accepts one shape for the `url` of a `github_repository` resource: HTTPS, written `https://github.com/<owner>/<repo>`, with no `.git` suffix. Other forms, SSH URLs included, are rejected with an `invalid_request_error`. The lab needs to rewrite the first two rows as `https://github.com/lab/arm` and `https://github.com/lab/rover`. A valid resource in Python looks like this:

```python
{
    "type": "github_repository",
    "url": "https://github.com/lab/rover",
    "authorization_token": "ghp_your_github_token",
}
```

Access to private projects comes from `authorization_token`.